# Troubleshooting Claude Code: a `Grep(docs/**)` deny rule has no effect

**Symptom.** You added these permission rules to a Claude Code settings file. Claude Code accepted them, yet Claude still searches `docs` with the Grep tool, and the second rule never blocks a write.

```json
{
  "permissions": {
    "deny": [
      "Grep(docs/**)",
      "Write(docs/**)"
    ]
  }
}
```

**Cause.** File permission checks in Claude Code look at `Edit(path)` and `Read(path)` rules. Five tools can be given a path other than `*` and have the rule accepted: `Write`, `NotebookEdit`, the legacy `MultiEdit`, `Glob` and `Grep`. No read, search or edit is ever compared with such a rule, so both entries above are inert.

**Fix.** Keep the path and change the tool name. The search tools, `Glob` and `Grep`, are governed by `Read` rules. The file-changing tools, `Write`, `NotebookEdit` and `MultiEdit`, are governed by `Edit` rules.

```json
{
  "permissions": {
    "deny": [
      "Read(docs/**)",
      "Edit(docs/**)"
    ]
  }
}
```

Applying a `Read(path)` deny rule to tools such as Grep and Glob is a best-effort attempt.

**If you wanted a prompt instead of a block.** An ask rule makes Claude Code request your approval. With `Read(docs/**)` as an ask rule, the prompt appears when Claude points Grep or Glob at a path that matches. It stays silent when Claude searches a working directory higher up and files from `docs` happen to be among the results.

**If you wanted to cover the whole tool.** Drop the parentheses and the path. A rule consisting of just `Grep` matches each use of Grep wherever it searches, and the same holds for a bare `Glob`, `Write`, `NotebookEdit` or `MultiEdit`.